Which application should an organization submit when it needs a Claude model that is restricted to verified organizations? The answer depends on what the organization intends to do: it applies to whichever of Anthropic's verification programs covers that use case, for example the Cyber Verification Program. This application is the route for requesting Claude Mythos 5.2, the model whose status on Claude Platform reads "Active (verification required)".